**For Google Cloud, Anthropic managed, I just put `$ANTHROPIC_API_KEY` in the Authorization header like usual when creating an external key, yes?**

The header keeps its Bearer form, but the credential is a Google access token. For Create External Key on Google Cloud (Anthropic managed), the call that registers a KMS key config for your organization, obtain the token with `gcloud auth application-default print-access-token`. Alongside it, send `Content-Type: application/json` and `anthropic-version: 2026-10-21`.

```bash
curl https://claude.googleapis.com/v1/projects/$ANTHROPIC_GOOGLE_CLOUD_PROJECT/locations/global/claudeOrganization/invoke/v1/organizations/external_keys \
    -H 'Content-Type: application/json' \
    -H 'anthropic-version: 2026-10-21' \
    -H "Authorization: Bearer $(gcloud auth application-default print-access-token)" \
    -d '{
          "provider_config": {
            "kms_arn": "arn:aws:kms:us-east-1:111122223333:key/abcd1234-5678-90ab-cdef-000011112222",
            "type": "aws"
          },
          "user_profile_id": "uprof_01SDCCSbTxrXDpWc1phhtcfK"
        }'
```

The shell runs the `gcloud` command and substitutes its output into the header.